**Q: Anthropic produces the Access Transparency records about its own staff's access. How can I check that those records haven't been changed after the fact?**

Verify your organization's transparency log, which is in beta. It is an append-only, signed record of your Access Transparency events, the entries on your Compliance API Activity Feed that report human access to and preservation of your content at Anthropic.

The log comes with inclusion and consistency proofs, and you check them on your own infrastructure, independently of Anthropic's serving systems. One condition matters for scope: events are committed to the log when they are recorded after your organization's transparency log is created. For those events, the log makes the record tamper-evident.